**Our slowest tool is a 45-minute data export. Which timeouts in an async tool loop do I need to touch?**

Anthropic's Python example for async tools on the Claude Messages API has two waiting limits, and both are the program's choices, so you can change them:

```python
MAX_WAIT_SECONDS = 600   # limit on one wait, passed as max_wait_seconds
MAX_IDLE_SECONDS = 1800  # limit after Claude ends its turn
```

The second one is your concern. After Claude ends its turn with a call running, the loop waits that long for a call to finish. If none does, the loop ends and cleanup stops the work. Set this limit longer than your slowest tool takes. Thirty minutes is too short for a 45-minute export, so choose a value above 2700 seconds.